**To make my agent's answers cheaper I've been fiddling with `max_tokens`. Is the format I ask for in the prompt worth touching too?**

Yes, the final-answer format is a cost lever of its own. Anthropic ran a 20-issue triage job on Claude Sonnet 5 with prompt caching on under three final-answer instructions, three runs each, on August 18 and 19, 2026. A one-line answer cost about $0.49 USD per run, a two-line answer about $0.57 USD, and a memo with six headed sections cost 2.8 times the one-line answer. The output cap wasn't what trimmed them: `max_tokens` was 700 for the two short formats and 3,000 for the memo, and no response reached its cap. Costs are means at list prices.